**Q: We have a bot that opens pull requests in our repo. Does PR Steward pick those up like any other PR?**

Not by default. PR Steward skips a bot's pull requests unless all three conditions hold: the repository is on github.com, the repository is set to **On** for PR Steward, and the repository lists that bot. A repository on GitHub Enterprise Server doesn't meet the first condition, so bot pull requests there are skipped. Even when all three are met, timing differs from a person's pull request: PR Steward starts automatically on a bot's pull request only after a check fails, not when it opens. PR Steward is in public beta on Claude Team and Enterprise plans.